A bootcamp student has put her add-on's name and version number in a comment at the top of her script, and she wonders where Claude Code actually expects that information.

For a Claude Code mod, these details go in the manifest, a JSON file saved as `.claude-plugin/plugin.json` inside the mod's directory. For a mod named `gallery`, the path is `gallery/.claude-plugin/plugin.json`, and the content can look like this:

```json
{
  "name": "gallery",
  "version": "0.1.0",
  "description": "Opens a pane that draws one sample",
  "author": { "name": "Your Name" }
}
```

In this example `author` is an object with its own `name` field, so she puts her name there. The manifest shown describes the mod only. The entry point is named separately in `hooks/hooks.json`, and the code lives in a file such as `hooks/register.js`.